`system_` in the Ruby SDK, `System` in the C# and Go SDKs, and `system` elsewhere all name the same agent field in Claude Managed Agents (beta). It holds the system prompt, which defines the agent's behavior and persona. A line such as "You are a helpful coding agent." fits there. The system prompt is distinct from user messages, and those messages are the place to describe the work to be done.